`runner.AddTools` in the Anthropic Go SDK tool runner gives Claude new tools during a conversation. The model receives the full definition of each added tool with the next request. On the runner's side the effect is immediate: the new tool replaces any earlier tool that has the same name. So if the message being handled already contains a call to that name, the new tool is the one that runs. Requests must carry the `inline-tools-2026-09-15` beta, which the runner leaves to the caller.

```go
if db.JustConnected() {
	runner.AddTools(dbQueryTool)
}
```